Cutting off one person's access to Claude right away, within an organization on the Team plan, is done by removing that member from the plan. Subscription cancellation won't have that immediate effect, since after a cancellation the team still has Claude through the end of the current billing cycle. Only member removal ends an individual's access on the spot.